# Five misconceptions about Anthropic's SDK clients for Amazon Bedrock

Each belief below concerns calling Claude on Amazon Bedrock's `bedrock-runtime` endpoint, and each is mistaken.

**"Python needs keys in the constructor."** `AnthropicBedrock`, imported with `from anthropic import AnthropicBedrock`, accepts `aws_access_key` and `aws_secret_key`, but the default AWS credential providers work in their place. These include `~/.aws/credentials` and the `AWS_ACCESS_KEY_ID` and `AWS_SECRET_ACCESS_KEY` variables. Messages go through `client.messages.create(...)` either way.

**"Temporary credentials aren't supported."** Python takes them with `aws_session_token`, and TypeScript with `awsSessionToken`:

```typescript
import AnthropicBedrock from "@anthropic-ai/bedrock-sdk";

const client = new AnthropicBedrock({
  awsAccessKey: "<access key>",
  awsSecretKey: "<secret key>",
  awsSessionToken: "<session_token>",
  awsRegion: "us-west-2"
});
```

The TypeScript client can also fall back on the default providers, and it sends requests with `await client.messages.create({ model, max_tokens, messages })`.

**"Python picks a default region."** Without `aws_region`, it tries `AWS_REGION` / `AWS_DEFAULT_REGION`, then the boto3 session or AWS profile, `~/.aws/config` included. If nothing resolves, the result is a `ValueError`.

**"Java has a separate Bedrock client class."** Java plugs a backend from `com.anthropic.bedrock.backends` into `AnthropicOkHttpClient`, using the default AWS credential provider chain:

```java
AnthropicClient client = AnthropicOkHttpClient.builder()
    .backend(BedrockBackend.fromEnv())
    .build();
```

Calls take the form `client.messages().create(MessageCreateParams.builder()...build())`.

**"C# is set up like Java."** C# does use a dedicated class, from the `Anthropic.Bedrock` namespace, with an awaited credentials helper:

```csharp
AnthropicBedrockClient client = new(
    await AnthropicBedrockCredentialsHelper.FromEnv()
    ?? throw new InvalidOperationException("AWS credentials not configured.")
);
```

Requests use `client.Messages.Create` with a `MessageCreateParams` that sets `Model`, `MaxTokens` and `Messages`.

In every language, keep the SDK pinned when calling models numbered 4.6 or lower. The latest version defaults to API version `2026-10-21`, which those models don't support on Bedrock.